Superhuman Docs, a plugin in the Claude marketplace that links Claude to a user's docs, tables and data, provides four content tools. They are `content_read`, `content_modify`, `content_duplicate` and `content_image_upload`. These four sit alongside the plugin's document, page, table and general tools in a list of 24.